An architecture firm's developer already runs several agents on Claude Managed Agents and wants one of them to open a desktop drafting program, click through its menus, and export floor plans.

The feature for screenshot, mouse, and keyboard control is the computer use tool, but it isn't currently available in Claude Managed Agents. The drafting task therefore needs a different route. Computer use is a client toolset, meaning the developer's own application executes Claude's calls. The developer can send a Messages API request with `{"type": "computer_toolset_20260801"}` in `tools`, on a model such as Claude Opus 5.6, and provide a desktop environment where the drafting program runs. The application performs each requested action there, returns a `tool_result` block for every `tool_use` block, and calls the API again.